**Q: One of our patents has no grant date on file. I figure the portfolio skill in claude-for-legal will just estimate the maintenance fee dates from the filing date?**

No, it is told to compute nothing for that patent. When an asset lacks the dates needed for computation, such as a grant date for a patent or a registration date for a trademark, the `/ip-legal:portfolio` skill in Anthropic's IP Counsel plugin tells Claude to leave the asset's `next_deadlines` list empty, add a note in its `notes` field, and list the asset as `unknown` in the initialisation summary. That summary labels the group "Unknown (missing key dates)" and says to fill the dates in before relying on reports.